`bedrock-runtime` identifies the legacy way of using Claude on Amazon Bedrock. The SDK client for it is `AnthropicBedrock`; the similarly named `AnthropicBedrockMantle` is not the client for this route. The legacy integration offers both global endpoints and regional endpoints. Some features are not supported on it, and its documentation lists them together with the model IDs and the client for each SDK language.